Mei renamed the internal hostname her team uses to sign in to Claude Code. The load balancer forwards the new host in its headers, so she expected the service to pick up the change by itself.

Claude apps gateway doesn't work that way. It builds its public origin only from `listen.public_url` in `gateway.yaml` and ignores `X-Forwarded-Host` and `X-Forwarded-Proto`. On Cloud Run, Mei updates `public_url` and redeploys, as any change to that setting requires.

The OAuth client must agree too. Its authorized redirect URI has to be `<public_url>/oauth/callback`, set before the first sign-in; for `https://claude-gateway.internal.example.com` that is `https://claude-gateway.internal.example.com/oauth/callback`.

One forwarded header is treated differently: the gateway honors `X-Forwarded-For` for client IPs, but only when `listen.trusted_proxies`, the list of front-end addresses it trusts, is set.